**Why Claude Desktop users are asked to sign in about every hour**

If people using single sign-on to an LLM gateway through Claude Desktop are prompted to sign in again roughly hourly, check whether `scopes` was set by hand. About one hour is a common ID token lifetime, and without silent refresh each expiry brings a prompt. Under the default `bearerTokenType: "id_token"`, an explicit `scopes` value is not extended with the scope that silent refresh requires. The missing piece is `offline_access`. Either include it in `scopes`, or leave `scopes` unset so that the defaults, which contain it, apply.